"Context window" is the Claude API term for the full span of text that a Claude model can reference while it generates a response. The response being written sits inside that span as well, so the term covers output along with input. A context window works as the model's "working memory." It should not be confused with the model's training data, the large corpus that the model learned from, which is a different thing.